Priya flipped on a reasoning setting in her Python budgeting assistant, which calls Claude Opus 5 on Amazon Bedrock. No error came back, so she marked the ticket done.

```python
additional_model_fields["thinking"] = {
    "type": "adaptive",
    "display": "summarized"
}
```

This requests adaptive thinking, in which Claude decides how much to reason, with the reasoning shown. Setting the flag only proves that the request was accepted. Three checks show what the thinking did:

1. Confirm that each response has two parts, reasoning content and final text. A `redactedContent` field is the exception, and it means thinking ran but is encrypted.
2. Read the reasoning and check that it genuinely works on the question rather than restating it.
3. Send a quick factual question and a hard multi-step one through the same configuration. The simple one usually returns quickly with little reasoning, while the hard one gets noticeably more.